Teams that deeply understand both technology and the business produce the best agents, according to Anthropic, which is why it advises financial institutions to staff their AI team with technologists and business experts together. At the same stage, once a pilot has proved its value, it recommends adding connections to market data feeds, CRM systems and risk databases. Both steps belong to Phase 2, "Expand strategically," in Anthropic's financial services guide to building autonomous AI agents.